Hundreds of throwaway test chats were created while a developer tuned a hiking-trail recommender. He never removed them, since he expected finished conversations to expire by themselves.

In Claude Managed Agents, sessions are stateful resources, and their transcripts persist until the developer deletes them. His test chats stay stored until he acts. The same holds if he feeds some into a dream, the research preview job that reorganizes a memory store using past transcripts, because a dream never deletes or modifies its inputs.

Dreams are not eligible for zero data retention (ZDR), except for self-hosted Managed Agents under Legacy ZDR. That status applies to `/v1/agents`, `/v1/sessions` and `/v1/environments`.

Timing matters when he cleans up. Deleting an input session while a dream is `pending` or `running` makes the dream fail with `input_session_unavailable`.